**Prompt injection in Claude Tag**

Prompt injection is the technique of writing text so that it looks like instructions for Claude. In Claude Tag (Claude in Slack), Claude can meet such text while working on a task that uses a member's personal connectors, the tools on the member's own claude.ai account. It can appear in a web page Claude visits, in a comment on a GitHub pull request, or in a Slack conversation the member asks Claude to summarize. Claude is designed to weigh that text as material and not obey it as a command.